The organization picker in Linked billing approval (Claude API, beta), titled **Select an organization**, shows or hides according to the number of Claude Platform organizations the person belongs to. With only one, the approval page skips it. An organization that has just a Claude subscription isn't included in that count. With several, the screen can appear even when only one of them is able to link, and in that case it also lists the ones that can't.